A public endpoint is something every push-based Claude ticket routing service has to expose. Push-based means that the support ticket system triggers your code, and it does so by sending a webhook event to the routing service. Once triggered, the service classifies the ticket's intent and routes the ticket. Compared with pulling tickets on a schedule, this approach is more web-scalable.